A developer runs Claude Fable 5 overnight to port a mobile banking app's screens to a new framework. The prompt ends with "look over your work when you finish," and the morning's output still departs from the specification in places.

That closing line relies on self-critique, where the agent that did the work also judges it. For long-running Claude Fable 5 tasks, separate verifier subagents with fresh context tend to outperform self-critique. A verifier subagent is a second agent whose job is to check the output, and fresh context means that it starts without the working history of the agent that built it.

Two changes follow. The developer makes self-verification an explicit part of the long-run prompt, and that prompt tells Claude Fable 5 to check at a set interval as it builds, using subagents that compare the work against the specification.